**Q: Honestly, won't Claude give the same math answer with or without a system prompt? The equation has one solution.**

The solution is the same, but the reply changes dramatically. Send "How do I solve 5x + 2 = 3 for x?" to the Claude API with no system prompt, and Claude immediately returns a complete step-by-step solution. That may be helpful, though it doesn't encourage the student to think the problem through.

Now pass a tutor's instructions in the `system` parameter: "You are a patient math tutor. Do not directly answer a student's questions. Guide them to a solution step by step." Claude then withholds the full solution and asks guiding questions, such as "What do you think would be a good first step to isolate x?"